**Why lenient input parsing hides a keyboard bug after migration**

Code that discards unknown input fields can misbehave once a Claude computer use integration moves to `computer_toolset_20260801`. Suppose a call asks for the same key ten times. A handler carried over from an earlier tool version sees a field it has never met, drops it, and presses the key once. The fix is to make the handler act on the count, which is optional and may be anything from 1 to 100. That field is `repeat`, on the toolset's `key` member.